**Q: Apart from the batch operations, what tool names does the Greenhouse MCP server expose to Claude?**

The Greenhouse listing in the Claude marketplace shows these single-record actions among the tools of the official Greenhouse MCP server, which connects Claude to a Greenhouse recruiting workspace:

- `activate_user`
- `add_candidate_note`
- `anonymize_candidate`
- `convert_prospect_to_candidate`
- `create_application`
- `create_applied_candidate_tag`
- `create_approval_flow`
- `create_attachment`
- `create_blocked_spam_source`

These nine are only part of the set, since the listing puts the total at more than 150 tools. Batch operations carry a `bulk_` prefix instead. For example, `activate_user` has the counterpart `bulk_activate_users`, and `create_blocked_spam_source` has `bulk_create_blocked_spam_sources`.